**Q: We rushed onboarding for the regulatory-legal plugin and left blanks. What happens to our gaps when nobody is named to handle them?**

The gap-surfacer skill in Anthropic's claude-for-legal repository defines three fallbacks. With no triager set in `## Gap response process`, assignment is left open. When the policy library names no owner for the affected policy, the gap is logged as `owner: [unassigned]` and you're told to fill in the library's Owner column. If an overdue material gap has no escalation path, it is still reported as overdue. For a missing triager or escalation path, the appended note tells you to run `/regulatory-legal:cold-start-interview --redo` or edit `~/.claude/plugins/config/claude-for-legal/regulatory-legal/CLAUDE.md`.